Missing evidence in a patent claim chart or civil element chart is shown as missing: the cell takes the state `needs-evidence` or `gap` and is "never a guess." This treatment comes from the no-extrapolation rule that the `/claim-chart` skill gives Claude in the `litigation-legal` plugin of Anthropic's claude-for-legal repository.